**Q: Nothing has been filed on this matter yet; it's only threatened. Surely `/portfolio-status` shouldn't be flagging it for a missing legal hold?**

It flags it on purpose. The "Hold gap" rule in the litigation-legal `/portfolio-status` skill, from Anthropic's claude-for-legal repository, is:

```
status in [threatened, active, discovery, trial, appeal] and legal_hold.issued == false
```

So a matter in any of those five statuses with no legal hold issued is listed under "Hold not issued on active litigation." The skill gives its reason for including the first status: "preservation duty attaches at reasonable anticipation, so `threatened` matters are in scope." By the skill's reasoning, a threatened matter without a hold is a gap even before a suit is active.